**Kick in the Claude Marketplace: An Overview**

Among the plugins in the Claude marketplace on claude.com is Kick, found at claude.com/marketplace/plugins/kick-co. A plugin in this marketplace is something a user adds to Claude, and adding this one makes it possible to search, categorize, edit and report in Kick.

The listing introduces the product in its own words as "the accounting ledger that helps you scale your judgment." That phrase is the listing's description of Kick. The same listing names four jobs that a user can do after connecting to Kick:

1. Categorizing transactions.
2. Reconciling the books.
3. Posting journal entries.
4. Running custom reports.

According to the listing, these jobs reach across all of a user's businesses or clients.

The plugin comes with a set of named tools. Nine of them are query tools for accounting data, and each of their names ends in `_query`: `financial_accounts_query`, `transactions_query`, `categories_query`, `classes_query`, `counterparties_query`, `rules_query`, `accounting_query`, `opening_balances_query` and `journals_query`. Several of these names echo the advertised jobs. Transactions and categories appear in the first job and in `transactions_query` and `categories_query`, while journal entries share their subject with `journals_query`.